Home brewers paste their batch notes into a troubleshooting app and want to read how Claude worked out why the beer tastes sour. The TypeScript developer turned reasoning on for Claude Opus 5.6, yet the "how I got there" box stays blank.

On the Claude API, thinking text is opt-in through the `display` field of the `thinking` parameter. Its default is omitted, meaning empty thinking text, on Fable 5/5.1/5.2, Mythos 5/5.1/5.2, Opus 4.7 and later, and Sonnet 5 and later. Setting it to `"summarized"` puts text into the stream.

```typescript
const stream = client.messages.stream({
  model: "claude-opus-5-6",
  max_tokens: 64000,
  thinking: { type: "adaptive", display: "summarized" },
  messages: [{ role: "user", content: "Why is my pale ale sour?" }],
});
```

The text appears in `"thinking_delta"` deltas as `event.delta.thinking`. With Claude Opus 5.6 and Claude Sonnet 5.6, each summary shows up only once its thinking block finishes.